**How can my code tell that a Claude answer got cut off by the length limit I set?**

Read `stop_reason` in the Messages API response. A value of `max_tokens` means that the request's `max_tokens` limit ended the response. For example, a Claude Opus 4.5 request with `max_tokens` set to `1` returned these fields:

```json
{
  "stop_reason": "max_tokens",
  "stop_sequence": null,
  "usage": {"input_tokens": 42, "output_tokens": 1}
}
```

By contrast, a "Hello, Claude" request to Claude Opus 5.6 with `max_tokens` at `1024` returned `end_turn`. The `usage` object reports token counts as `input_tokens` and `output_tokens`. For a longer answer, raise `max_tokens`. On models where thinking is always on or on by default, thinking tokens also count toward that limit.